# FAQ: Claude Code's setup wizard for Agent Platform (Vertex AI)

Google Cloud's Agent Platform is the current name of Vertex AI. These questions concern the login wizard that connects Claude Code to it.

**Which credentials can the wizard use?**
There are three options for authenticating to Google Cloud. You can rely on Application Default Credentials from the `gcloud` tool, supply a service account key file, or use credentials that your environment already holds.

**I signed in with `gcloud` credentials and now want a service account key file. How do I switch?**
Run `/setup-vertex` in Claude Code. The command reopens the wizard whenever you like after sign-in. Besides credentials, it can change the project, the region and the model pins.

**What does the model pin step show when I rerun the wizard?**
It starts from the models you currently have pinned.

**Where do my choices end up on disk?**
By default the wizard writes to `~/.claude/settings.json`. With the `CLAUDE_CONFIG_DIR` environment variable set, the destination becomes `$CLAUDE_CONFIG_DIR/settings.json`.

**Are these the steps for the Code tab in the Claude Desktop app too?**
No. Using Agent Platform in the Desktop app's **Code** tab calls for a different setup, and it depends on who installed the app. Where your organization installed it, ask your administrator to configure the app for Agent Platform. Where you installed it yourself, follow the single-machine setup steps and enter the Agent Platform connection and model values.